**I want plain text instead of clickable links in Claude Code. A coworker says `FORCE_HYPERLINK=false` actually turns links on. Who's right?**

It depends on the version. Before Claude Code v2.1.314, the values `false`, `no`, and `off` enabled hyperlinks, so your coworker is describing older behavior. From v2.1.314 on, any of `0`, `false`, `no`, or `off` makes Claude Code render all hyperlinks as plain text.

"All" includes the two kinds that stay clickable when the variable is unset: the footer's PR or merge request badge and long sign-in URLs. The value `0` isn't among those that had the reversed effect, so it's a good one to use:

```bash
export FORCE_HYPERLINK=0
claude
```